**`permission_policy`, `permissionPolicy`, `PermissionPolicy` on custom tools**

`permission_policy` is spelled `permissionPolicy` in the Java and PHP SDKs and `PermissionPolicy` in C# and Go. On a Claude Managed Agents (beta) custom tool, which your application executes, the value `{"type": "auto"}` has the server check each call. Execution remains on your side, so your code should run only the calls that are allowed.

```json
{
  "type": "custom",
  "name": "get_weather",
  "description": "Get current weather for a location",
  "input_schema": {
    "type": "object",
    "properties": {
      "location": {"type": "string", "description": "City name"}
    },
    "required": ["location"]
  },
  "permission_policy": {"type": "auto"}
}
```